**How many times a failed transcript write is attempted**

Three attempts in total is the ceiling for one batch of transcript entries: the first write plus up to two retries, separated by a short backoff. That rule covers writes that reject. A write that times out gets no second try, since the first request could still reach the backend. The Claude Agent SDK applies this best-effort policy to the `append()` method of a `SessionStore`, the adapter that mirrors session transcripts to external storage such as an object store, key-value store, or database.